`git.allowed_hostnames` is checked against the host of each repository URL on a self-hosted Claude Managed Agents server, and a URL whose host isn't listed gets a `400` response. The text of that error says that the URL must be on `github.com`. The wording stays the same when the setting lists other hosts, so the message doesn't describe what the server is configured to accept.